"Delete Account" is the button that removes a Claude account. To reach it, navigate to Settings > Account, click "Delete Account," and follow the prompts. Deleting the account is permanent, and afterward you no longer have access to saved chats. If "Contact support" appears in place of the button, the Support team has to assist with the deletion.